Marcus is building an internal support tool with the Agent SDK, and the tool launches Claude Code behind the scenes. He wants it to carry its own rules, so he has been asking each user to hand-edit configuration.

An application that launches Claude Code can pass managed settings itself through the SDK `managedSettings` option. This holds for Agent SDK apps like his, and also for Claude Desktop and IDE extensions. Claude Code calls settings supplied this way parent settings, and the launching application is the embedding host.

Marcus should expect different results on company-managed laptops. By default, Claude Code can ignore parent settings when an admin source, such as an MDM policy or a managed settings file, supplies the policy. On a machine where the host did supply the settings, `/status` in the Claude Code CLI lists `Enterprise managed settings` with `(parent process)`.